**curl example for a local session's messages? Which key?**

Use a Compliance Access Key with the `read:compliance_user_data` scope. Admin API keys (`sk-ant-admin01-...`) get a 403 Forbidden, and the Claude Compliance API's session endpoints are open only to Claude Enterprise organizations. Put the ID of the local session (one that ran on a user's machine) in the path:

```bash
curl --fail-with-body -sS \
  "https://api.anthropic.com/v1/compliance/apps/sessions/local/clls_01HxKpLmNoPqRsTuVwXyZaBc/messages" \
  -H "x-api-key: $ANTHROPIC_COMPLIANCE_ACCESS_KEY" \
  -H "anthropic-version: 2026-10-21"
```

Three top-level fields come back. `session` is an envelope of type `compliance_local_session` with the session's metadata. `data` is a paginated array of `compliance_local_session_message` objects. `next_page` is the pagination cursor, and it is `null` once there are no more messages to fetch.